**Guided onboarding in the Confidence plugin**

The Confidence plugin for Claude Code provides guided onboarding for new Spotify Confidence accounts. The onboarding includes user invitations, SDK client setup and data warehouse configuration. Four warehouses are named for that configuration: Snowflake, BigQuery, Databricks and Redshift. A user starts by running the slash command below and then follows the setup wizard.

```
/confidence:onboard-confidence
```